Removing both web tools from an agent while leaving the other six built-in tools on takes two short entries in Claude Managed Agents (beta). Each entry names a tool inside the toolset's `configs` array and sets `enabled` to false, written `False` in Python. Tools without an entry stay enabled by default. With the Python SDK:

```python
agent = client.beta.agents.create(
    name="Local Refactorer",
    model="claude-opus-5-6",
    tools=[
        {
            "type": "agent_toolset_20260401",
            "configs": [
                {"name": "web_fetch", "enabled": False},
                {"name": "web_search", "enabled": False},
            ],
        },
    ],
)
```